**Product wants our new Claude Fable 5.2 assistant (Ruby backend) to "keep going" when the model declines something. Is that a console setting, or code I have to write?**

It's code, in the request itself. Refusal fallbacks are opt-in, and a refused `claude-fable-5-2` request with no fallback configured just stops. For new code, the recommended default is the server-side `fallbacks` parameter, which names a model to fall back to. It is a beta feature, so it goes on the beta messages call with the beta header `server-side-fallback-2026-07-01`:

```ruby
message = client.beta.messages.create(
  model: :"claude-fable-5-2",
  max_tokens: 16000,
  fallbacks: [{model: "claude-opus-4-8"}],
  messages: [{ role: "user", content: "Draft the release summary" }],
  betas: ["server-side-fallback-2026-07-01"]
)
```

If your provider lacks server-side fallback support, omit `fallbacks` and use the Ruby SDK's `Anthropic::BetaRefusalFallbackMiddleware`, which retries from the client.